Owen writes a Linux viewer for a fishing cooperative whose boats call in over video. He wonders what his display code should do if the picture's size changes partway through a call.

The SDL2 renderer in the Zoom plugin's Video SDK Linux guide, part of Anthropic's knowledge-work-plugins repository, checks this on every frame. It reads the stream's dimensions with `GetStreamWidth()` and `GetStreamHeight()` and compares them with the stored values. When no texture exists yet, it creates one. When the width or height differs, it destroys the old texture and creates a new one at the current size. The texture comes from `SDL_CreateTexture` with `SDL_PIXELFORMAT_IYUV`, the YUV format that lets frames go in without RGB conversion, and `SDL_TEXTUREACCESS_STREAMING`.

```cpp
if (!texture_ || width_ != width || height_ != height) {
    if (texture_) SDL_DestroyTexture(texture_);
    texture_ = SDL_CreateTexture(renderer_, SDL_PIXELFORMAT_IYUV,
                                SDL_TEXTUREACCESS_STREAMING, width, height);
    width_ = width;
    height_ = height;
}
```